While working through the customer-support breakout in Anthropic's agent-sdk-workshop repository, Priya, a customer success engineer, reads every draft reply with the customer record open beside it. She worries that the agent might describe a plan the customer is not on, so she compares the two by hand each time.

One experiment suggested for this breakout addresses that habit: adding the `verifier` sub-agent, a helper agent alongside the main support agent. Its job is to verify, before a reply is sent, that the facts in the reply match the customer's actual plan and history. The breakout's mock data includes customer records with plan tiers and history, so there is something concrete to check against. Priya can add `verifier` to her component selection, rerun tickets T-1047 through T-1050, and compare the replies with her earlier ones.